**How to make a Claude Code policy mod fail closed when its check throws**

A policy mod is a plugin that an organization deploys to Claude Code to decide which other mods may load. It makes that decision in a hook on the `plugin.register` event. By default the decision fails open: if the hook throws or exceeds its time limit, Claude Code skips it and loads the mod that was being checked. These steps change the result for thrown errors.

1. Move the check out of `register` into a named function.
2. Register that function, and attach `.catch` to the result of `on(...)`.
3. In the handler, pass on any mod whose `e.tier` isn't `user`. The tier says where a mod would run: `prepend`, `user`, `append` or `builtin`. This step keeps a broken check from blocking built-in mods or the mods your organization lists.
4. Stop what remains.

In `acme-guard/hooks/register.js`, the JavaScript looks like this:

```javascript
const BLOCKED_CALLS = ['process.run', 'process.spawn']

async function checkMod($, e, next) {
  const blocked = e.uses.calls.filter((call) => BLOCKED_CALLS.includes(call))
  if (e.tier === 'user' && blocked.length > 0) {
    if (e.provides) return next({ ...e, provides: { ...e.provides, modules: [] } })
    return { refuse: 'Acme policy: mods may not call ' + blocked.join(', ') }
  }
  return next(e)
}

export function register(on) {
  on('plugin.register', checkMod).catch(async ($, e, next) => {
    if (e.tier !== 'user') return next(e)
    if (e.provides && !next.called) return next({ ...e, provides: { ...e.provides, modules: [] } })
    return { refuse: 'Acme policy check failed, so this mod was not loaded' }
  })
}
```

Any other hooks your mod registers, such as audit hooks on `tool.call` and `fs.write`, stay inside `register` beside this one. The `e.provides` field requires Claude Code v2.1.326 or later.

After this change, an exception in `checkMod` keeps the user's mod from loading. Timeouts are a separate case: don't rely on the handler for a check that exceeds its time limit.